Work-product markings vary by jurisdiction, so Launch Radar's README in anthropics/claude-for-legal tells teams to have their GC (general counsel) confirm the exact privilege header before deployment. The header comes from the plugin config and is placed at the top of the memo, `./out/launch-radar-<date>.md`. Both the header and the file are the job of the one worker in the template that holds Write. Equipped with `Read`, `Write` and `Edit` and with no connectors, that worker is `memo-writer`.